Diego has just joined a company and faces a repository he doesn't know. His new team also has rules about how code should be written, and he wants an AI assistant to respect them from the start.

The first step of Anthropic's "Claude Code, Level 1: From Ticket to Pull Request" workshop covers this situation and is called "set the context first." It goes in order. Attendees clone the repo, which in the workshop is a fintech merchant console they haven't seen. Next they have Claude Code map it. Then they set up a CLAUDE.md containing their team's standards. All of this comes before any planning or building, and Diego would leave the session with a CLAUDE.md he wrote himself.